**One of our customers closed their account. How do I retire all of their stored tokens in Claude Managed Agents at once, without looping over each credential?**

Archive that customer's vault, the container that holds an end user's credentials in Claude Managed Agents (beta):

```
POST /v1/vaults/{id}/archive
```

No loop is needed, because archiving a vault cascades to every credential inside it. The secret values are purged, while the records themselves are retained for auditing. You therefore lose the tokens but keep the evidence that the vault and its credentials existed. If you subscribe to webhooks, the cascade is visible there too: a `vault.archived` event fires for the vault, and a `vault_credential.archived` event fires for each underlying credential.